Farid manages two agents in one Terraform configuration: a coordinator, and a helper whose system prompt he revises often. He wants the coordinator to pick up each revision of the helper.

With the Anthropic Terraform provider, the coordinator's `anthropic_beta_agent` resource references another agent through `multiagent.coordinator.agents.agent`. The block takes `id`, the agent ID, and an optional `version`, the specific agent version to use, which must be at least 1 if specified. To follow new versions, Farid sets `version` to the referenced agent's own `version` attribute. That read-only number starts at 1 and increments when the agent is modified. If the helper is the resource `example_beta_agent`, the coordinator contains:

```terraform
multiagent = {
  coordinator = {
    agents = [{
      agent = {
        id      = anthropic_beta_agent.example_beta_agent.id
        version = anthropic_beta_agent.example_beta_agent.version
      }
    }]
  }
}
```